**If Enterprise Frontier Safeguards writes conversations into our own bucket, can my team open those files and look through old prompts? What is actually in there?**

The bucket receives what Enterprise Frontier Safeguards (EFS, currently in beta) calls Sealed Safety Data. It has three parts: prompts, responses, and model reasoning. All of it is encrypted in Anthropic's format when it is written to your storage.

Your team can't read it. Owning the bucket settles where the data lives, but Sealed Safety Data stays unreadable to your staff even in your own cloud account. The bucket therefore won't work as a place to browse earlier prompts, answers, or reasoning.